`COPY --chmod=644` is the instruction that puts a forward proxy's certificate authority (CA) certificate into a Claude Enterprise MCP tunnel image. It copies `forward-proxy-ca.crt` to `/etc/ssl/certs/forward-proxy-ca.crt` with mode 644, so that the image trusts the proxy. Above it sit a `# check=skip=InvalidDefaultArgInFrom` comment, the `IMAGE` argument, and a `FROM` line that uses the argument.

```dockerfile
# check=skip=InvalidDefaultArgInFrom
ARG IMAGE
FROM ${IMAGE}
COPY --chmod=644 forward-proxy-ca.crt /etc/ssl/certs/forward-proxy-ca.crt
```